**Can Claude's earlier thinking go in a user turn?**

*To give Claude its prior reasoning as context, I copied the `thinking` block into my next user message. The Claude API rejected it:*

```text
messages.{i}.content: thinking blocks may only be in `assistant` messages
```

No, a `user` message can't hold one. Thinking blocks contain the reasoning that Claude produced before answering, and the API accepts them only in messages with the `assistant` role. Finding one in a `user` message, it returns this 400 `invalid_request_error`.

Put the block back in the assistant message where it originated. Look at the message that the error's index points to, take the thinking block out of it, and restore the block to its original assistant turn.